# Comparison: Account Paths and Workspace Paths in the Claude API Service Accounts Endpoints

Under the base path `/v1/organizations/service_accounts`, the beta organization part of the Claude API reference covers two kinds of work. One kind manages service accounts: creating, listing, getting, updating and archiving them. The other manages a service account's workspaces: adding, listing and removing them. Comparing the single-account path with the workspace paths shows a repeated pattern.

| Path after the base path | GET | POST | DELETE |
|---|---|---|---|
| `/{service_account_id}` | Get Service Account | Update Service Account | not listed |
| `/{service_account_id}/workspaces` | List Workspaces For Service Account | Add Workspace To Service Account | not listed |
| `/{service_account_id}/workspaces/{workspace_id}` | not listed | not listed | Remove Workspace From Service Account |

The first two rows each pair a GET with a POST on one shared path. At `/v1/organizations/service_accounts/{service_account_id}`, GET retrieves the account and POST updates it. At `/v1/organizations/service_accounts/{service_account_id}/workspaces`, GET returns the list of that account's workspaces and POST adds a workspace to it.

Removal differs in two ways. It is the only Service Accounts operation that uses the DELETE method, and it is the only one whose path holds two identifiers, `{service_account_id}` for the account and `{workspace_id}` for the workspace:

```
DELETE /v1/organizations/service_accounts/{service_account_id}/workspaces/{workspace_id}
```

Authentication does not vary from row to row. All five operations in the table require an OAuth access token with the `org:admin` scope, and none of them accepts an Admin API key.